**Code review question: our Claude Managed Agents handler confirms subagent tools straight from the idle event's ID list. What would you change?**

Move the trigger from the idle event to the tool call's own event. On the primary stream (the session-level event stream), a subagent's `session.thread_status_idle` can arrive earlier than the calls named in its `stop_reason.event_ids`, and a `user.tool_confirmation` for a call whose event hasn't arrived yet can return a 400 error. Instead, check each call's `evaluated_permission` value as its event reaches the primary stream, and answer the call at that point if the value is `ask`. The field is spelled `evaluatedPermission` in the Java and PHP SDKs and `EvaluatedPermission` in C# and Go. These multiagent features are part of the Managed Agents beta (header `managed-agents-2026-04-01`).